A facilities developer writes an agent on `claude-sonnet-5` that plans shuttle-bus rotas, working inside a Claude Platform organization that already has HIPAA readiness enabled. To stop uploading the whole conversation each turn, she tries message threads, the beta feature that keeps a conversation on the server for a short time. The request returns a 400 error containing:

```json
"details": {
  "error_code": "thread_unsupported_request",
  "unsupported": ["hipaa"]
}
```

The request content is not the cause. For `/v1/messages` requests with `thread`, the HIPAA status is "Not eligible", so a workload that must meet HIPAA requirements cannot rely on message threads. Threads also don't support organizations that have HIPAA readiness enabled, which is what the value `hipaa` reports. The fix is to remove `thread` and send the full conversation on each Messages API request. The rejected request came back before the model ran and used no tokens.